**Keeping a Claude Code session from modifying hooks or host configuration**

On a self-hosted runner, a session executes model-directed code and shouldn't be able to write to the operator's files. Bake the wrapper script, the host's `~/.claude/`, and the directory passed as `--hooks-dir` into the image, or attach them as read-only mounts. Separately, close off every runner process's working directory from reads and writes by all other processes on that host. Together these steps form per-runner filesystem isolation, a hardening item for Claude Code self-hosted environments (public beta, Team and Enterprise plans).